Agent versioning in Claude Managed Agents, where each changing update creates a new immutable version of the agent's configuration, serves three purposes. Reproducibility comes from pinning a session to a known-good config, as in `{type: "agent", id, version: 3}`. Safe iteration means the agent can be updated without breaking sessions already running on the old version. Rollback covers regressions: if a new system prompt performs worse, new sessions can be pinned to the prior version during debugging.